A training coordinator has run three AI workshops, yet most colleagues still ignore the tools. She wants to know how use spreads when it does spread. Seth Hain, SVP of R&D at the healthcare technology company Epic, described one pattern in a Q&A with Anthropic.

Hain called adoption at Epic "a very natural progression", because the company gave everyone the ability to explore AI. Pockets of learning often began with one individual and then reached teammates and neighbors. Epic's in-person culture helped, he said, through quick ideas traded in the break room or hallway, and through the excitement of showing a colleague something built over the weekend. Epic then created internal tools that let people see who was using AI and what they were doing with it, so others could adopt it quickly and try more.